Group queued Claude API requests by end customer before you submit them as Message Batches, so that no batch holds more than one customer's work. The reason is the scope of attribution: whichever `uprof_` user profile ID accompanies the batch covers all of the requests in it. That ID is the value of the batch's `anthropic-user-profile-id` header.